A bakery owner, Idris, mentions while chatting with Claude that every Monday he tallies wholesale orders and compares them with his flour stock. He never says he wants it automated, and he wonders afterward whether he had to use special wording to get help with it.

He did not. The description of the `build-agent` skill in Anthropic's Small Business plugin says to use it whenever the owner describes something repetitive they wish were automatic. Its listed phrasings include "I do this every week," "build me an agent," "automate this for me," "turn this into a workflow" and "I want this to happen every Monday." The description also says: "Reach for it when they describe a routine, even without asking for automation." Idris's account of his Monday tally therefore fits the trigger for `build-agent`, the skill that turns a hand-done task into a named, reusable one.